Ninety days is how far back the Common Room watchlist skill looks when it searches for champions who changed jobs. The long lookback exists because a job change is often detected weeks or months after the person began the new role. The date attached to each move reflects the month that role started, not the moment of detection, and Common Room returns it in the property `jobChangeDate`.